A developer whose Claude application recommends materials may want to refine the ceramic criteria and test the change separately from the metal or polymer criteria. That is possible when every material has a prompt of its own, sent in a separate parallel request. Being able to test and improve each sub-task's prompt on its own is the easier optimization that a parallelization workflow offers.